Reference-match scoring compares an app's output with an expected ("gold") output. The `/claude-api build-eval` workflow for Claude apps flags a hazard with it: when the gold outputs were derived from one of the models under comparison, matching them rewards imitation of that model. The risk is especially relevant when the gold came from the incumbent model in a migration. The workflow tells the user about the problem and prefers a rubric or a pairwise judge, or else has a human verify a sample of the gold outputs first.